A request may leave your application with two credentials, but it should arrive at the Claude API with one. This comes up on API version `2026-10-21` when a C# v13, Go v2 or Java v3 SDK client talks to a gateway, an intermediary that checks its own token. The client sends the token in one header and the API key in `X-Api-Key`. Configuring the client is only half the job: the gateway also has to delete the header that holds its token, `Authorization`, before passing the request along.